**Am I right that a PM can just ask Claude about exposure in plain English, and it draws on the firm's own systems?**

Yes, that matches what Anthropic's guide "The AI Investment Firm" describes. In Claude Enterprise, portfolio managers and deal partners can ask plain-English questions such as "What's my beta-adjusted net in European cyclicals?" or "Which portfolio companies are behind plan this quarter?" Claude answers using context from the firm's position, portfolio and risk systems, which it reaches through connectors. According to the guide, this happens inside a project scoped to that team.